**I'm sure I configured a cutoff for Claude Desktop SSH sessions on our Linux server, yet the log says `No unattended limit is set`. What did I miss?**

When that line appears in `remote-server.log`, check two things: that `/etc/claude-desktop-ssh/settings.json` exists on the host, and that it has an `unattendedLimitMinutes` key spelled exactly that way. For a 60-minute limit on running with no Claude Desktop connection, the file contains:

```json
{"unattendedLimitMinutes": 60}
```

If SSH logins start in a container, the file belongs in that container's own `/etc`. Also look at when the line was logged, because one from before you wrote the file should be ignored. To retest, connect once from Claude Desktop (6.6395.0 or later), wait a minute, and read the log again.